A freelance mobile developer has been hired to put video meetings inside a client's phone app for Android. She has installed the Zoom plugin for Claude, which lives under `partner-built/zoom-plugin` in Anthropic's knowledge-work-plugins GitHub repository, and she wants to know which file to open first.

The file `skills/meeting-sdk/references/android.md` is the entry point. Titled "Meeting SDK (Android) Pointers", it exists to provide a stable link target for Android Meeting SDK questions. It is a short page of pointers, and its "Start here" entry names a single destination:

```
../android/SKILL.md
```

She opens that Android skill file first. The pointer page also lists common forum questions and a few pieces of practical guidance that she can return to later.